The settings file for a brewery's tap-list copywriter names one Claude model, and the developer pastes that name into the notes for every eval run. She is about to start hill-climbing, the `/claude-api hillclimb` loop of changing the app, re-running a fixed eval and comparing scores with the baseline.

Her notes record only what the app asked for. A silent substitution on the server side would mean that a different model produced the outputs, and that invalidates every comparison between variants.

The check happens before round 1. She runs one smoke case, a single eval input sent to confirm the basics, and reads the `model` field from the Claude API response instead of from her config. She compares that value with the model she intends to tune. The `runner-scaffold.mjs` eval runner asserts this by default, but her own script needs the explicit check.